**Q: `ANTHROPIC_BASE_URL` points to our gateway, yet my Claude Code background session shows "No LLM gateway" where Claude's reply should be. What went wrong?**

The session never received your LLM gateway's address, so its requests fail. The message begins: "No LLM gateway: a gateway set in your shell isn't passed to a session opened from another folder." It appears when you dispatched, woke, or restarted the session from a folder other than the one the message names, while `ANTHROPIC_BASE_URL` was set to your gateway.

While you're attached, the notice under the prompt shows a short form: `No LLM gateway: opened from another folder · respawn from ~/project`. Before v2.1.302, the same situation produced a sign-in error such as `Not logged in · Please run /login`, without naming the folder.